Leaving an optional key out of a join payload is the right move whenever its value is anything other than a non-empty string. The Zoom plugin's `zoom-meeting-sdk-web-client-view` skill sets this rule for Zoom Meeting SDK Web Client View: construct the payload, add optional keys conditionally, and do not send them as `undefined`. The keys it names as examples are `userEmail`, `tk` and `zak`, and the method that receives them is `ZoomMtg.join()`.